# Questions and answers on PayPal fees and the close packet in month-end-prep

These answers describe month-end-prep, a skill in Anthropic's small-business plugin that guides Claude through month-end close.

**Why does a PayPal sale look larger than its QuickBooks deposit?**
According to the skill's gotchas reference, PayPal's transaction report shows the gross sale amount, whereas QuickBooks often records the net bank deposit left after PayPal fees. Setting gross against net always yields a gap equal to the fee. That gap is expected and correct, and it is not a reconciliation error.

**Which figure does Claude compare with the QuickBooks bank deposit?**
It uses the net payout from the PayPal settlement report, which is `transaction_info.transaction_amount.value` minus `transaction_info.fee_amount.value`.

**How close must the two numbers be?**
If the delta is under USD 0.50 after the fee adjustment, Claude marks the item RECONCILED.

**What happens when flags are still open at the end of the close?**
Claude holds at the skill's Step 6 gate and does not export the close packet. The packet is the final artifact the business owner files or shares with their accountant, so exporting it with open flags would bake errors into the record.

**Must the owner fix everything first?**
No. The owner has to acknowledge every flag, either by resolving it or by explicitly deferring it, for instance by saying "mark that as 'to review later'".

**Where do deferred items go?**
They should be listed in the close packet's Action Items sheet rather than silently dropped.